**Our dashboard logs input and output tokens per call. Is there a similar number for web fetches?**

There is, in the same `usage` object. A Messages API response reports the number of fetches made by Claude's web fetch tool at `usage.server_tool_use.web_fetch_requests`:

```json
"usage": {
  "input_tokens": 25039,
  "output_tokens": 931,
  "server_tool_use": {
    "web_fetch_requests": 1
  }
}
```

This response shows a single fetch, reported alongside 25,039 input tokens and 931 output tokens. Note the nesting: `input_tokens` and `output_tokens` sit at the top of `usage`, while the fetch count is one level down, inside `server_tool_use`. Add that path to the fields that your logger already reads.